**`anthropic.BetaSessionEventSendParams` carrying a custom tool result (Go SDK, beta)**

`BetaSessionEventSendParams` has an `Events` slice of `anthropic.BetaManagedAgentsEventParamsUnion` values, and a custom tool result travels in it as the `OfUserCustomToolResult` variant. The struct goes to `client.Beta.Sessions.Events.Send` along with the ID of the Claude Managed Agents session. Read the call's `evaluated_permission` first: confirm an `ask` before running the tool, and never run or answer a `deny`.

```go
_, err = client.Beta.Sessions.Events.Send(ctx, session.ID, anthropic.BetaSessionEventSendParams{
    Events: []anthropic.BetaManagedAgentsEventParamsUnion{{
        OfUserCustomToolResult: &anthropic.BetaManagedAgentsUserCustomToolResultEventParams{
            CustomToolUseID: "sevt_abc123",
            Content: []anthropic.BetaManagedAgentsUserCustomToolResultEventParamsContentUnion{{
                OfText: &anthropic.BetaManagedAgentsTextBlockParam{Text: "All 42 tests passed."},
            }},
        },
    }},
})
if err != nil {
    panic(err)
}
```